A developer on a payments team, Tomasz, wants a single piece of code that can raise an alarm, mark it as seen, and close it later. He also needs to know what a successful reply looks like so that his test can check for it.

One endpoint covers all three actions. In the PagerDuty Events API v2, as documented in the pagerduty-api skill of the claude-tag-plugins repository, `POST /v2/enqueue` triggers, acknowledges or resolves an alert. The base URL is `https://events.pagerduty.com`, and the `event_action` field in the body picks the action.

The call returns HTTP status `202` with a body of this form:

```json
{"status":"success","message":"Event processed","dedup_key":"..."}
```

Tomasz's test therefore expects `202` and looks for `"status":"success"`. The returned `dedup_key` is the per-incident key under which events are grouped.